`sealed under a different encryption key` tells you that the old server in a self-hosted Claude Managed Agents rollback or restore needs the keys from your encryption key rotation. Set two variables and start the server again. `CMA_STORE__CREDENTIALS_ENCRYPTION_KEY` gets your newest key. `CMA_STORE__CREDENTIALS_ENCRYPTION_KEYS_RETIRING` gets the new release's value for a redeploy, if it has one, or, for a restore, the key your server had when you took the backup. On Kubernetes they go in the `cma-server-keys` Secret, and on Docker Compose in the old `.env`.